Worry that relatives or other people will be told can hold someone back from asking for help. In general, nobody else is contacted, because what you tell a responder is treated as confidential at crisis helplines, including the ones that Claude displays. One main condition changes this: the responder's belief that a safety risk is both immediate and serious. Responders in that position will usually attempt to work things through with you before anything else. Since each service has a slightly different policy, asking at the start of the conversation is a way to learn the rules.